**Q: What do the letters mean in Q3'24A and Q4'24E? I saw them in the earnings-reviewer plugin's report template.**

They separate actual results from estimates. The year notation rule in the earnings-analysis skill, part of the earnings-reviewer plugin in Anthropic's financial-services repository, uses A for actual and E for estimate. Q3'24A therefore labels actual results for the third quarter of 2024, and Q4'24E labels an estimate for the fourth quarter of 2024. The E also attaches to full fiscal years in the earnings update report's tables, where columns carry headings such as FY2024E and FY2025E.